Before a finished Excel data pack is handed over, it goes through one last review in seven areas. Claude checks the workbook's structure, the accuracy of its data, how years and numbers are formatted, whether professional formatting standards are met, whether the content is complete, whether it is documented, and the final output file. This review is the Final Delivery Checklist of datapack-builder, a skill in the investment-banking plugin that Anthropic publishes in its financial-services repository on GitHub.